**Q: I'm scripting a flow that creates a Zoom user and then schedules a meeting for them. If the meeting step blows up, how do I avoid leaving an orphan account behind?**

Use a rollback. The "User and Meeting Creation Chain" guide in the partner-built Zoom plugin (in the anthropics/knowledge-work-plugins GitHub repository) shows one in `provisionUserWithMeetingSafe`. It calls `createUserAutoActivate`, then `createMeetingForUser`. On failure, it deletes the user only if the user was created and the error message includes "meeting", and then it rethrows the original error.

```javascript
async function provisionUserWithMeetingSafe(userInfo, meetingInfo) {
  const accessToken = await getAccessToken();
  let createdUser = null;
  
  try {
    // Step 1: Create user
    createdUser = await createUserAutoActivate(userInfo, accessToken);
    
    // Step 2: Create meeting
    const meeting = await createMeetingForUser(createdUser.id, meetingInfo, accessToken);
    
    return { success: true, user: createdUser, meeting };
    
  } catch (error) {
    // Rollback: Delete user if meeting creation failed
    if (createdUser && error.message.includes('meeting')) {
      console.log(`Rolling back: deleting user ${createdUser.id}`);
      try {
        await deleteUser(createdUser.id, accessToken);
      } catch (deleteError) {
        console.error('Rollback failed:', deleteError.message);
      }
    }
    
    throw error;
  }
}
```